Viktor teaches a week-long programming workshop, and his handouts match one particular version of Claude Code. He wants the classroom machines to stop updating on their own until the course is over. Looking at `autoUpdatesChannel`, he finds only `"latest"` and `"stable"`.

That key picks which release channel updates follow, and neither value stops them. To turn Claude Code auto-updates off entirely, Viktor sets `DISABLE_AUTOUPDATER` in the `env` key of his settings. It is an environment variable, so it belongs inside `env` and not at the top level beside `autoUpdatesChannel`.

Choosing `"stable"` would not have met his goal. That channel still delivers updates, following a version that is typically about one week old and skipping releases with major regressions, so the installed version could change during the workshop.